**Q: `tool_removal` for an inline-defined tool: repeat the schema, or name only? And is it reversible?**

Name only, and yes. On the Claude Messages API with the `inline-tools-2026-09-15` beta header, `tool_addition` may carry a whole definition, but `tool_removal` takes a reference:

```json
{
  "role": "system",
  "content": [
    {
      "type": "tool_removal",
      "tool": {"type": "tool_reference", "name": "db_query"}
    }
  ]
}
```

The withdrawal applies from that point in the conversation onward. To bring `db_query` back, append another `role: "system"` message with a `tool_addition` block that either defines the tool again or re-offers it. An agent can therefore lose a tool for one phase of a task and regain it for the next. The system message must follow the usual placement rules and can't come directly after a paused turn. Use a model that supports mid-conversation system messages, for example `claude-opus-5-6`.